**Personal settings leaking into team sessions**

Jamal is trying out a runner on his Mac, and teammates' sessions are picking up his own commands and instructions from `~/.claude/`. His workaround is to rename that folder before every launch.

An environment variable does the job. A runner for a Claude Code self-hosted environment (public beta on Team and Enterprise plans) seeds each session's config directory from a startup snapshot of the host's `~/.claude/`. Setting `SELF_HOSTED_RUNNER_HOST_CONFIG_DIR` makes it seed from a different path, such as a folder holding only the team's configuration:

```bash
export SELF_HOSTED_RUNNER_HOST_CONFIG_DIR=/etc/claude/team-config
claude self-hosted-runner --environment-secret-file /etc/claude/environment-secret --base-dir '<writable-dir>'
```

Here `<writable-dir>` is a placeholder for his runner's base directory. If Jamal wants no host configuration in sessions, he points the variable at an empty directory, which disables seeding. Later edits to the chosen folder take effect only after the runner restarts.